Prompt input undo in Claude Code changed shortcuts several times in the 1.0 series. Version 1.0.33 introduced it, bound to Ctrl+Z and the vim `u` command. Version 1.0.44 changed Ctrl+Z to suspend Claude Code, with `fg` to resume, and moved undo to Ctrl+U. Version 1.0.45 moved undo again, to Ctrl+_, to avoid breaking existing Ctrl+U behavior and to match zsh's undo shortcut.